Trespass to chattels is reduced to three baseline elements in the element templates of the claim-chart skill, within Anthropic's litigation-legal plugin, which cite Restatement (Second) of Torts §§ 217 and 218. The template requires the plaintiff's possessory interest in the chattel, the defendant's intentional interference with the plaintiff's use or possession, and actual damage. It names dispossession, impairment of condition and deprivation of use as forms of that damage. Where the jurisdiction's pattern instruction or governing statute differs, that law controls.